An airline maintenance team wants its work-order plugin to keep a log watcher running in the background and to post to a team URL on certain events. The author asks whether these additions change how the plugin is classified for reviewers.

They do. In the Claude Enterprise Plugins API, a version that is not `remote` (no MCP server, CLI, or equivalent) gets `reach: privileged` when it declares any of these:

- A hook of any type, including one that posts to a URL
- A monitor, meaning a background command that keeps running during a session (`monitors/monitors.json` counts)
- An LSP server (`.lsp.json` at the plugin root counts)
- A workflow (any file in a root `workflows/` folder counts)
- Settings applied to the member's app

Whatever runs does so where the member's session runs, possibly their own computer, and some items can still send data elsewhere.